**A replacement refresh token sits one level below the access token**

When a stored OAuth credential for an MCP server is rotated in a Claude Managed Agents vault (beta), the new access token is set on the object passed to `.auth(...)`, while the new refresh token is nested deeper. Reading the Java request from the outside in: `CredentialUpdateParams` takes `.auth(...)`, `BetaManagedAgentsMcpOAuthUpdateParams` takes `.refresh(...)`, and the token itself lands on `BetaManagedAgentsMcpOAuthRefreshUpdateParams`.

```java
CredentialUpdateParams.builder()
    .vaultId(vault.id())
    .auth(BetaManagedAgentsMcpOAuthUpdateParams.builder()
        .accessToken("xoxp-new-...")
        .expiresAt(OffsetDateTime.parse("2026-05-15T00:00:00Z"))
        .refresh(BetaManagedAgentsMcpOAuthRefreshUpdateParams.builder()
            .refreshToken("xoxe-1-new-...")
            .build())
        .build())
    .build();
```